A farmers' cooperative has a PHP ordering site and a Ruby delivery planner, both talking to Claude Managed Agents (beta). Moving to Claude API version 2026-10-21, a developer plans to strip every fixed `type` label from both codebases in one sweep.

The sweep would go too far, because the rule depends on how each request is written. SDK objects supply a one-value `type` themselves: PHP's `with()` no longer takes it, and a model instance in Ruby SDK v2 has a default for it.

```php
ManagedAgentsTextBlock::with(text: 'Hello Claude!');
```

```ruby
Anthropic::Beta::Sessions::BetaManagedAgentsTextBlock.new(text: "Hello Claude!")
```

Requests written as PHP arrays or Ruby hashes did not change and still need `type`, as in the Ruby hash `{type: "text", text: "Hello Claude!"}`. The developer should remove `type` from `with()` calls, may remove it from `.new` calls, and must leave arrays and hashes alone.